A pull request can be merged while its Sentry issue remains open, because the trigger for resolution is a release that includes the commit, and the merge alone has no such effect. Two actions end the wait: resolving the issue manually, or creating a release that has commits associated with it. This account of Sentry's behavior comes from Anthropic's Sentry autofix quickstart in `anthropics/claude-quickstarts`, where a Claude Managed Agents session prepares the fix and a person reviews and merges it.